A treasury analyst named Devin manages a wallet that holds plain tokens on several chains and also has funds lent out and staked. He wonders whether a check against outside data will see both kinds of holdings.

The tres-asset-balance-validation skill in the TRES Finance plugin for Claude Code covers both by fetching two DeBank endpoints via bash for each EVM wallet (a `0x...` address on an EVM platform). Token balances come from `https://pro-openapi.debank.com/v1/user/all_token_list`, which covers all chains without requiring a `chain_id`. DeFi protocol positions come from `https://pro-openapi.debank.com/v1/user/all_complex_protocol_list`, which returns LP (liquidity pool), staking and lending positions with their underlying token amounts.

For Devin's wallet, the first call supplies the plain tokens across his chains, and the second supplies what sits inside his lending and staking positions. The skill then compares both sets with his TRES Finance data.